Three odd things turned up in one afternoon for the admin of a recipe and meal-planning app that offers a Claude-based cooking helper to grocery chains. A setting change was rejected. A control he expected wasn't on the screen. Later an error code came back that nobody recognized. He began pasting each one into a team chat thread, hoping a colleague had seen it before.

His company serves Claude to its own customers and is rolling out Enterprise Frontier Safeguards (EFS), a beta on Claude Platform that is available under its agreement with Anthropic. EFS has a troubleshooting guide for companies in that position, and its scope is refused changes, missing controls, and error codes. All three of his symptoms fall inside that scope. He should sort each symptom into one of those categories and look it up in the guide, which is titled "Troubleshooting."